`block_ms` takes a value from 1 to 999, or `None` for non-blocking polls, on the Python SDK's mid-level work poller for Claude Managed Agents self-hosted environments. Two neighboring arguments shape the same loop. `reclaim_older_than_ms` lets the poller re-claim work items that are still leased to a dead worker, and `drain` ends the poller once the queue holds nothing more.

```python
client.beta.environments.work.poller(
    environment_id=environment_id,
    environment_key=environment_key,
    block_ms=500,
    reclaim_older_than_ms=2000,
    drain=True,
)
```